Imagine finding an Azure workload's Microsoft Entra token somewhere it should never have been copied, while your Anthropic federation issuer accepts lifetimes of `86400` seconds. The longer the accepted lifetime in `max_jwt_lifetime_seconds`, the longer that token can still be traded for Claude API access. Matching narrowly on the `oid` claim (the identity's object ID) limits the set of identities that can perform an exchange. The response to the leak itself is to disable the federation rule in Workload Identity Federation.